A farm's irrigation agent on Claude Opus 5.5 checks soil sensors through a series of tool calls. Partway through the loop, the code adds a message to cut Claude's effort to `low`, yet the developer is told by a colleague that the remaining sensor rounds won't be affected.

The colleague is right. With per-message effort (beta, header `mid-conversation-output-config-2026-07-01`), a new level begins only at a `user` turn with new input, and a turn made up solely of `tool_result` blocks doesn't qualify.

```json
{"role": "system", "content": [], "output_config": {"effort": "low"}}
```

Placed directly after a `user` turn with new input, this message applies to Claude's reply to that turn. Placed anywhere else, such as after an `assistant` turn, it waits. For the irrigation agent, `low` starts when the farmer next types something.